**Incident investigation and Kubernetes fixes at Money Forward**

Kubernetes issues at Money Forward can be fixed automatically, with a pull request submitted within five minutes, by an internal AI agent called Lumos. For investigating incidents, the company has a second tool that searches logs and brings up past cases, and its name is Sherlock. Anthropic's case study lists both among the things Money Forward's team built using Claude Code.